**How an MCP client signals support for tools or context in sampling**

Before a Model Context Protocol (MCP) server puts `tools` or `toolChoice` into `CreateMessageRequest.params`, the client has to permit it. In the design of SEP-1577 (created 2025-09-30, Final, a historical record that later protocol changes may supersede), that permission is the optional `tools` object under `ClientCapabilities.sampling`. A second permission covers context inclusion: `includeContext` values other than `"none"` are allowed by the optional `context` object in the same place. Both fields are typed `object`, and a client may declare either of them.

```typescript
sampling?: {
  context?: object;
  tools?: object;
};
```